If a streaming response from the Claude API has begun and then delivers nothing for 5 minutes, the Anthropic Ruby SDK fails that stream by default. Developers who need a shorter or longer allowance for silence supply a number of seconds, and those who want no such limit supply `nil`. The setting is `stream_idle_timeout`, accepted both by `Anthropic::Client.new` and by `request_options`.

```ruby
anthropic = Anthropic::Client.new
stream = anthropic.messages.stream(
  max_tokens: 1024,
  messages: [{role: "user", content: "Hello, Claude"}],
  model: Anthropic::Model::CLAUDE_OPUS_5_6,
  request_options: {stream_idle_timeout: nil} # no idle limit
)
```